The Harvest plugin for Claude lists eight tools that concern projects and tasks. They are `create_project`, `create_task`, `add_task_to_project`, `assign_user_to_project`, `get_project_budget`, `list_projects`, `list_tasks` and `list_project_assignments`. The plugin acts as the signed-in person when it works with Harvest, which means that it only sees or changes what that person's role and permissions allow.